**Naming a folder of three message types**

Writing an internal glossary for a comic-script assistant, a developer needs one label for the cases, notices, and replies exchanged about safety, plus a line on who sees them.

Enterprise Frontier Safeguards (EFS, in beta) already has the term. Safety Correspondence is the collective name for Safety Cases, Safety Notices, and the customer's Safety Case Responses. Two parties can read it: the customer's team and Anthropic. The glossary entry should add that Anthropic keeps its own record of Safety Correspondence wherever the Safety Cases are delivered, and that authorized Anthropic personnel can read that record. Neither the correspondence nor Anthropic's record of it contains prompts or responses. The readable copies of those are Transcripts, a separate category that Anthropic's identities can't read in the customer's bucket.